A person who talks with Claude on the web or in Claude Desktop and wants to choose the language of voice mode has two menu paths, as Anthropic described them in the Claude changelog on December 17, 2026. One goes from Settings to General, then Voice, and ends at Language. The other, which Anthropic listed first, goes from Settings to Capabilities, then Voice, and ends at the option called Spoken language.